Porting drone firmware to a new sensor board is a long job, and a robotics startup wants Claude Opus 4.8 to handle it as an agent that edits files, runs builds and delegates pieces to subagents. The request template was copied from a chat feature and allows only a small output.

Two settings need to change. The first is the effort parameter, which tunes intelligence against token spend. For coding and agentic use cases on Claude Opus 4.8, `xhigh` is the level to start with and the best setting for most of them. The second is the max output token budget. At `xhigh` or `max` effort, that budget should be large, so the model has room to think and act across its subagents and tool calls. The startup begins at 64k tokens and tunes the figure from there as real runs come in.